When a single chart or block of text on a slide needs revising, a comment points Claude at that spot. With comments turned on in Claude Slides, click the element and type what should be different. After you post, Claude carries out the edit and answers in the thread. This works only for people with edit access to the deck, and the comment should be posted with the Send to Claude box still checked.